**Q: Claude Code says "Cannot switch renderers while work is running in the background". What work? How do I get past it?**

Something you started is still running, such as a background shell or a subagent. Switching renderers with `/tui` restarts the Claude Code process, and that restart would abandon the job, so Claude Code refuses and saves nothing.

You have two ways out: let the work complete, or stop it yourself with `/tasks`. After that, repeat the command you wanted:

```text
/tasks
/tui fullscreen
```

Use `/tui default` on the second line if you were trying to leave fullscreen rendering.